A few weeks of watching pull requests should come before enforce mode, according to the CI README of the pull request review crew (anthropics/claude-quickstarts), with the closest attention on pull requests that would have passed without any person. During that time branch rules are untouched. The crew posts only its single comment and a neutral mark check, and both the comment and `report.json` give the number of people it would request. This is observe mode, the default, written as `mode = "observe"` in `crew.toml`.